A developer of a translation-memory tool wants to send a few test prompts from her terminal, using only her company's Google login. Her company subscribes to Claude Models on Google Cloud (Anthropic managed), the Claude API operated by Anthropic and accessed with Google credentials.

The `ant` CLI (latest version, 1.43.0 or later) handles this in three steps. She names the project and workspace, signs in to Google, and checks the result:

```bash
export ANTHROPIC_GOOGLE_CLOUD_PROJECT="translation-memory"
export ANTHROPIC_GOOGLE_CLOUD_WORKSPACE_ID="wrkspc_..."
gcloud auth application-default login
ant auth status
```

The flags `--google-cloud-project` and `--google-cloud-workspace-id` can replace the two exports. The last command should report `Google Cloud` as the active credential. She skips `ant auth login`, which doesn't apply on this platform. If a different credential appears, a higher-ranking setting such as `ANTHROPIC_API_KEY` or `ANTHROPIC_PROFILE` may still be set and has to be unset.